**Continuing a compacted conversation: what passed and what failed**

One new user turn was accepted; one extra entry in `tools`, or a reworded system prompt, drew a 400 error. Those outcomes describe the request sent right after compaction at a token threshold (trigger of 50,000 tokens), which returned a reply made of a compaction block followed by a thinking block. Anthropic ran this on November 9, 2026, with Claude Fable 5.2 and Claude Opus 5.5 using adaptive thinking on the Messages API, counting one such conversation per model. The setting in force was `prefix_mismatch_behavior`, with the value `"error"`.